Developers working with Managed Agents through the google-cloud-sdk package in Anthropic's TypeScript SDK got an API addition for agents on 2026-10-14. Release 0.1.0 of the package, the same one that brought native OpenTelemetry tracing to the client, extended Managed Agents agents with a new item whose name is `execution_identity`.